Sheet-music files arrive from dozens of small websites when a choir director's assistant app, built on `claude-opus-5`, gathers public-domain scores. The developer scrutinizes page text for injected instructions but passes download details along without a second look, thinking of them as bookkeeping.

Those details reach Claude too. With the browser use tool (`browser_toolset_20260801`), downloads are reported as entries in the `state_changes` field of the `browser_state` block, and the API renders them into text. An entry's `url`, `path`, and `error` all end up in what Claude reads, so each must be treated as untrusted, like tab titles and URLs.

The API quotes and escapes these three values the same way it handles tab titles, where it escapes double quotes and backslashes. The length and character limits it enforces on the block are only a minimum, not a defense against prompt injection.